**Q: Is there a way to see whether the Claude app is connected without leaving Slack? I'd rather not dig around in settings.**

There is. Select **Claude** in your Slack sidebar and open the **Home** tab, which shows your connection details for the Claude app in Slack. The same tab has the **Disconnect** option for removing your Claude account from the app.

The Slack connector, which lets Claude in claude.ai search Slack on Team and Enterprise plans, is managed elsewhere. It appears in claude.ai under **Customize > Connectors**, where a **Disconnect** button on **Slack** indicates a successful connection.